`Constrained`, `StructuredOutputModelTrait` and `StructuredOutputModel` are the three names imported for a constrained structured outputs model in the Claude PHP SDK, a class defining the JSON schema that Claude's response follows. Each lives in its own namespace under `Anthropic\Lib`: the attribute in `Attributes`, the trait that the class uses in `Concerns`, and the interface that the class implements in `Contracts`.

```php
use Anthropic\Lib\Attributes\Constrained;
use Anthropic\Lib\Concerns\StructuredOutputModelTrait;
use Anthropic\Lib\Contracts\StructuredOutputModel;
```